# Pins and the served version in the Claude Enterprise Plugins API

A plugin in a Claude Enterprise organization can hold many versions, each an immutable snapshot of files from one upload. The *served version* is the one members receive. An unpinned plugin normally serves each new upload as soon as it is stored, while a *pinned* plugin stores new versions without serving them until someone chooses one.

The Plugins API, which is available to Claude Enterprise organizations only (not Claude Console organizations or those with HIPAA readiness enabled), moves the served version of an organization-owned plugin with `POST /v1/organizations/plugins/{plugin_id}` under the `write:plugins` scope. Naming an earlier version rolls back. Naming a newer one promotes a build that was stored but not served. No version is created, members see the change before the response arrives, and the response is the plugin object.

Three side effects accompany each success:

1. **The plugin becomes pinned.** `served_version_pinned` reads `true`, and neither the API nor claude.ai offers a way to unpin. Even naming the version that is already served pins an unpinned plugin, which ends the automatic serving of later uploads.
2. **The pin counts as set through the API.** Saves in claude.ai stop moving the served version until someone picks a version in claude.ai or a publish into the plugin goes through. In both cases the plugin remains pinned.
3. **Any wait is cancelled.** A version that was waiting for its content scan is kept in storage, but it reaches members only if someone chooses it.

One case looks like a no-op. When the plugin is already pinned, nothing is waiting, and the request names the current served version, no field changes, no event is recorded, and the version's scan is not checked. The pin is nevertheless set through the API, and no field on the plugin reveals that.